An empty or short page doesn't mean you've seen every restricted or banned user profile. When you list profiles on the Claude API with `enforcement_status[]=restricted` and `enforcement_status[]=banned`, a page can come back with zero results, or with a count below `limit`, while more profiles remain. A loop that stops on a small page can therefore miss some. The correct stopping condition is `next_page` being `null`.